**Does the Snyk Security plugin for Claude only produce a bill of materials, with testing left to something else?**

No, the listing names both actions. In the Claude marketplace, the Snyk Security plugin's SBOM/AIBOM entry reads "Generate and test Software/AI Bills of Materials." SBOM stands for Software Bill of Materials and AIBOM stands for AI Bill of Materials, and the capability is described as generating and testing them. This is one of the plugin's five supported scanning types, alongside SAST, SCA, IaC and Container Security. The tool list includes `snyk_sbom_scan` and `snyk_aibom`, whose names match the two kinds of bill.